Gemini MCP is a plugin for Claude that appears under the name "Gemini" in the plugin marketplace on claude.com. The Gemini in question is the digital-asset exchange, and the plugin brings that exchange directly into Claude. Its marketplace listing describes it as a secure read-only plugin that connects AI assistants to three things: live crypto markets, prediction markets and the user's own trading accounts.